Before launching a marathon-coaching chatbot, its founder is picking a Claude model. Runners will log workouts in one conversation across a whole training season, so she wants older messages condensed automatically without building that herself.

That requirement narrows the choice. The feature is server-side compaction, which summarizes earlier parts of a Claude API conversation on the server so that it can continue past the context window limit. It is offered in beta on Claude 4.6 and later models and on Claude Mythos Preview. A model older than Claude 4.6, such as Claude Haiku 4.5, falls outside that list.

For the coaching bot, this means selecting a Claude 4.6 or later model, or Claude Mythos Preview, and noting in the launch plan that the feature it relies on is still in beta.